Care protocols at a chain of veterinary clinics are written as Claude Docs documents, and a developer wants them copied into the tablet app that nurses use. She walks every chat's `artifacts` array through the Compliance API and never finds them.

Claude Docs documents have their own listing. List code artifacts returns them, each with `artifact_type` set to `claude_docs`. A document's `versions` list is empty and its `published_version_id` is `null`, so there is no version ID to pass anywhere. The current text is requested with the artifact's ID:

```
GET /v1/compliance/apps/code/artifacts/{artifact_id}/content?multi_file_format=zip
```

The response is a ZIP archive of Word files. Downloading Claude Docs through the Compliance API is in beta. These endpoints serve only Claude Enterprise organizations and need a Compliance Access Key with the `read:compliance_user_data` scope.